**Two documents that describe Claude Sonnet 5.5, and what each one is for**

The names "system prompt" and "system card" sound alike, but for Claude Sonnet 5.5 (model ID `claude-sonnet-5-5`) they refer to separate publications that answer separate questions.

The system prompt is the one that Claude Sonnet 5.5 uses on claude.ai and in the Claude apps. It is published in the Claude Platform release notes, at https://platform.claude.com/docs/en/release-notes/system-prompts/claude-sonnet-5-5. Its stated scope is those consumer surfaces, so a reader who wants to know which prompt the model uses in the apps should start there.

The system card covers safety. It records the safety evaluations of Claude Sonnet 5.5 and the deployment decisions made for that model. Unlike the system prompt, it is hosted on Anthropic's main site, at https://www.anthropic.com/document/claude-sonnet-5-5-system-card.

Both documents concern a single model. A third reference has a wider scope: the "Model deprecations" page, at https://platform.claude.com/docs/en/about-claude/model-deprecations, lists lifecycle status and retirement commitments for every Claude model. It matters here because Claude Sonnet 5.5 is a legacy model. It remains available, with the status Active (legacy), while Claude Sonnet 5.6 is the current Sonnet model. Claude Sonnet 5.5 was released on September 28, 2026, and its retirement will come no sooner than September 28, 2027.

A student of the model can therefore sort questions by subject. The prompt used in the apps appears in the release notes, safety testing and deployment reasoning appear in the system card, and retirement commitments appear on the deprecations page.